**Forced `tool_choice` in fallback credit**

`tool_choice` counts as forced when it is `any` or `tool`. Under Claude's fallback credit beta (`fallback-credit-2026-07-01`), where a retry redeems a refusal's token on a fallback model, a forced value makes the API reject a retry with the refusal's assistant message appended:

```text
fallback_credit_token: the appended-assistant retry form is not available for requests with a forced tool_choice; resend the original request body (without the appended assistant message) to redeem this token.
```

Remove that assistant message and send the request again. A request on which server tools also ran has no redeemable form.